Get Service Account Workspace Member, in the Claude API, takes two path parameters, both strings. `workspace_id` is the ID of the workspace, and `service_account_id` is the ID of the service account. They fill the placeholders in `GET /v1/organizations/workspaces/{workspace_id}/service_accounts/{service_account_id}`. The endpoint also accepts a header named `anthropic-version`, an optional string. Calls need an OAuth access token with the `org:admin` scope rather than an Admin API key, which is not accepted.